**A fictional late-firing alert among the On-Call Kit's test fixtures**

An alert that fires 40 minutes late because its evaluation window is too long is the scenario of one made-up incident thread in Anthropic's On-Call Kit. A release causes an error spike, Mel Ortiz calls the threshold "way too slack", and a rollback by Priya Shah restores the baseline. She then writes "flag for alert review: `deploy-error-rate` fired 40m late", having argued for a 5-minute window in place of the 30-minute one. The thread is explicitly labeled a fictional test fixture. It is INC-2030, stored at `test-fixtures/corpus/threads/INC-2030.md` in the anthropics/oncall-kit repository on GitHub.